**What's the practical difference between a regular Claude artifact and an AI-powered one? An example would help.**

Anthropic's June 25, 2025 announcement used flashcards to show the difference. An artifact is an app, tool or game that Claude creates from your description. You could ask Claude for a set of flashcards on one topic, and the result would be a single-use artifact. With AI capabilities embedded, you can instead ask Claude to build a flashcard app that lets its users pick their own topic and generate their own cards. The single-use artifact becomes an interactive app that you can use yourself and share more broadly.